`claudeCodeProcessWrapperEnabled` affects how Claude Desktop on 3P Code sessions over SSH sign in to AWS. Ordinarily, a session on a Linux or macOS host uses the host's AWS profile whose name is set in `inferenceBedrockProfile` ("AWS profile name"). Once `claudeCodeProcessWrapperEnabled` is on, a host's launcher leads over that named profile.